Hobby beekeepers logging hive inspections should get through the Claude approval page without being asked which organization they represent. The app's developer wants to know what controls that question.

The content of the request does. In signing in with Claude (a Beta Service, subject to change), a request needs no organization when it meets two conditions: it carries only sign-in scopes (`openid`, `email`, `profile`, `offline_access`), and it has no `connection_type`. The approval page then skips organization selection.

So the beekeeping app builds its request from those scopes and omits `connection_type`, `connection_auth_target`, and `user_profile_id`, none of which sign-in uses. Any request outside those conditions, a Linked billing request for example, needs one of the person's Claude organizations. One exception remains on the app's side: its **Who can link** setting can still limit sign-in to members of the developer's organization.